**I just got Access Transparency set up for our Claude account and I'm not sure what I'm looking for. Where do the records show up, and what's actually in them?**

Look in your Compliance API Activity Feed. Each time Anthropic personnel read your retained Messages API or Claude Code content, Access Transparency adds an event of the type `anthropic_access` to that feed. The event carries three pieces of information: when the access took place, which department made it, and why it was made. So if Anthropic personnel read some of your retained Claude Code content, you would find an `anthropic_access` event in the Activity Feed giving the time, the department and the reason.